**Q: Code review question: a teammate's TypeScript script streams from `claude-opus-5-6`, appends every chunk to a string, and prints it after the loop. Users stare at a blank terminal. What should change?**

Write each piece of text as it arrives. The recommended practice for streaming with the Anthropic TypeScript SDK is to always flush output, and `process.stdout.write()` is the call that displays text immediately. The pieces are called text deltas, and they arrive in `content_block_delta` events:

```typescript
const stream = client.messages.stream({
  model: "claude-opus-5-6",
  max_tokens: 64000,
  messages: [{ role: "user", content: "Describe a tide pool" }],
});

for await (const event of stream) {
  if (
    event.type === "content_block_delta" &&
    event.delta.type === "text_delta"
  ) {
    process.stdout.write(event.delta.text);
  }
}
```

Moving the write inside the loop puts every delta on screen at the moment it is received.